At 7,500 context tokens, with no summary written yet, the Claude Cookbook's Python instant compaction demo begins building its first session memory in the background. From then on, a refresh happens whenever the context has grown by at least 2,000 tokens since the previous update, and no refresh can fire before the first summary exists. These demo defaults are low; production code would use higher values. In `InstantCompactingChatSession`, the 7,500 figure is `min_tokens_to_init` and the 2,000 figure is `min_tokens_between_updates`.

```python
session = InstantCompactingChatSession(
    system_message="You are a helpful assistant",
    min_tokens_to_init=7500,
    min_tokens_between_updates=2000,
)
```